**What does `thinking.block_binding` need in order to be accepted?**

*Before I add `block_binding` to our Claude API request builder, what are its prerequisites? We call Claude Haiku 5.5 and Claude Sonnet 5.5.*

The field, which holds the `prefix_mismatch_behavior` setting for thinking blocks that fail the prefix check, is in beta and needs the `thinking-binding-controls-2026-08-01` beta header. Without that header, the request returns a 400 `invalid_request_error` whose message ends in:

```text
block_binding: Extra inputs are not permitted
```

If you see this message, add the header, turn thinking on, or remove the field. Your two models carry a further condition: on Claude Sonnet 5.5 and Claude Haiku 5.5, `block_binding` works only with `thinking: {"type": "adaptive"}`. Have your builder include the field only on requests that carry both the header and adaptive thinking.